A media group has two Anthropic organizations, one for its newsroom tools and one for its ad-sales tools. Its cloud admin would like to point both at a single shared storage bucket to keep the Google Cloud project tidy.

Customer-owned storage for Enterprise Frontier Safeguards (EFS, in beta) on Claude Models on Google Cloud (Anthropic managed) calls for a new Google Cloud Storage bucket used by one organization alone. Each of the group's organizations should get its own. An organization that already has a bucket can use that one.

The bucket comes before EFS itself. Follow the steps in "Set up customer-owned storage on Google Cloud Storage" through the end of "Create and test the bucket", and only then turn on EFS for a workspace. If the EFS card later can't be selected, whether the bucket passed **Test setup** is the first thing to check.